**Troubleshooting: a Claude Code mod looks plainer in the VS Code extension**

**Symptom.** A mod's `ui.render` hook returns a tree of elements, and in the Claude Code VS Code extension some of the styling or behavior is missing.

**Cause.** The extension ignores certain element props and draws the element as if they had never been set. Find the symptom below.

*Code has no colors or line numbers.* On a `Code` element the extension disregards `language`, `path`, `startLine`, `format`, and `wrap`. A block with `format: 'diff'` therefore shows the raw text of the diff.

*A button's shortcut does nothing.* `hotkey` is ignored on a `Button`, along with `plain`, `autoFocus`, `action`, `hover`, `variant`, and `role`. Users in VS Code press the button by clicking it, or by pressing Enter once it has focus.

*A box sits in the wrong place.* The extension skips `position` on a `Box`, together with its `top`, `left`, `right`, and `bottom`. It also skips `alignSelf`, `borderDimColor`, and `hover`.

*Text styling has no effect.* A `Text` loses `size`, `mono`, `tabular`, and `hover` in VS Code. Testing in the terminal won't show the first three either, because the terminal also ignores `size`, `mono`, and `tabular`.

*`autoFocus` or `rows` has no effect on a field.* `autoFocus` is ignored on both `Input` and `Select`, and `rows` is ignored on an `Input`.

*A graphic ignores `isInteractive`.* That prop is dropped from an `Svg` in the extension.

**Fix.** Rewriting the prop's value won't help, since the extension ignores the prop itself. Check that the tree still reads correctly and stays usable with these props left out.